**Hiding the "Dangerously always allow" button**

Approval cards in Claude for Excel, PowerPoint, Word, and Outlook carry a "Dangerously always allow" button, and selecting it puts the user in the mode labeled "Skip all permissions". An admin can take this button off the cards. Anyone then in "Skip all permissions" lands in "Accept all edits". In the Claude for M365 `disabled_features` configuration key, the slug that does this is `permission_mode.dangerously_always_allow`.